At a newsroom, several editors share a package of instructions, code repositories and plugins for Claude in Slack. The tools developer wants a notice saying which part someone edited, ideally quoting the new wording.

That package is a Claude Tag Bundle, which Activity Feed event names call a proxy profile. Edits to these parts produce `ccr_agent_proxy_profile_updated` while the Compliance API is on, and `updated_fields` says which part was touched:

| Value in `updated_fields` | Part edited |
| --- | --- |
| `system_prompt_addendum` | Instructions |
| `github_installation_permissions` | Repositories |
| `plugin_ids` | Plugins |

The notice can report "instructions changed" and identify the Bundle from `profile_id`. It cannot quote the wording from this event, since the instruction text is not included in it. The Claude Tag API is in beta and available only to Claude Enterprise organizations.